npm on Windows creates `.ps1` launcher scripts for its commands, and PowerShell's execution policy can block them from loading. For Claude Code this can strike at two moments. Installing through npm can fail on `npm.ps1`, and typing `claude` after an npm install can fail on `claude.ps1`. Either way PowerShell raises a `SecurityError` (shown with `PSSecurityException`) whose text says the file "cannot be loaded because running scripts is disabled on this system".